**Production versus sandbox: what Salesforce needs first**

A Salesforce admin who connects a sandbox org to Claude Desktop can begin the org preparation with no billing prerequisite. Production orgs are different, because Salesforce has a condition that must be met before the admin registers Claude Desktop as an agent and activates the hosted Salesforce MCP server. That condition is usage-based billing, which a production org needs and a sandbox org does not.